**We linked our AWS account to Anthropic months ago and only now set up Claude Platform on AWS in it. Is there anything left to do?**

Yes, this is what refreshing a linked cloud account is for. A refresh in Anthropic's Verification Portal verifies the account again and links its new Claude Platform organization to your organization. It applies when you set up Claude Platform on AWS, or Claude Models on Google Cloud (Anthropic managed), after the account was already linked.

Treat the refresh with the same care as the original link, because you can't undo the new organization link yourself. Before you refresh, go through the "check for reasons to wait" step, just as you would before linking an account for the first time.